Programmatic access to the same agentic development harness found in Claude Code is what the Claude Agent SDK gave Cresta, by the company's account. Cresta had used Claude Code as an internal dev tool, finding it very effective at the software development side of building an agent. It then joined the harness to its conversation intelligence, CX (customer experience) expertise, evaluations, and runtime in the agent builder Conductor. The account comes from Renjie Li, Conductor's Engineering Lead.